**An agent did something odd overnight. What are my options for seeing into a Managed Agents session after the fact, and going forward?**

Claude Managed Agents (beta) gives you three routes, each answering a different question.

To learn what the agent did, open the session viewer in the Claude Console. It needs no code, but only Developers and Admins can access it.

To learn what the work consumed, read the session's `usage` totals (`Usage` in C# and Go), which cover tokens, server tool use, active time, and list cost.

To have a session's turns, model requests, and tool uses show up in your own observability platform, set up OpenTelemetry tracing.

For last night's run, the session viewer is the place to inspect the behavior, and `usage` tells you what it cost at list rates.